**The Artifacts setting in Claude organization settings**

Artifacts is an organization setting on Claude Team and Enterprise plans. When it is on, users can create artifacts, publish them to a shareable Anthropic-hosted page, and share them within the organization. An admin enables it in this order:

1. Turn on "Cloud code execution and file creation" in Organization settings > Capabilities.
2. Go to Organization settings > Artifacts.
3. Turn on Artifacts.

The Capabilities step has to come first.